The build script for a bike-route planning app stamps each release's date into the `anthropic-version` header. Its author saw that the header looks like a date and hoped this trick would keep the app on the newest Claude API behavior.

The header names a published API version, and there are three: `2023-01-01`, which was the initial release, `2023-06-01`, and `2026-10-21`, the latest. The aim behind the script is sound, since Anthropic recommends using the latest API version whenever possible. The way to reach it is a fixed value:

```
anthropic-version: 2026-10-21
```

Moving up deserves a code review, because `2026-10-21` removed the `temperature`, `top_p` and `top_k` parameters from the Messages API, among other changes. One exception limits the recommendation: on Amazon Bedrock, `2026-10-21` is available only for Claude 4.7 and later models, and earlier models there keep their current version.